**Q: Our company wants Claude Code to go through our AWS account, but with normal company logins. Is there something for that?**

Yes, that is the job of Claude apps gateway. It is a service you host yourself, placed between your developers' Claude Code clients and whichever model provider your organization uses. Behind it, Claude Code can run on Amazon Bedrock, Claude Platform on AWS, Google Cloud, or Microsoft Foundry. Developers log in through single sign-on (SSO) with your corporate identity provider, you decide which models each group may use, and usage telemetry flows to your own observability tools over OTLP, the OpenTelemetry Protocol. For an AWS setup, you would point the gateway at Bedrock or Claude Platform on AWS as its upstream.